Rebuilding self-built images is a conditional step in upgrading a Claude Enterprise MCP tunnel. It applies when a forward proxy's CA (certificate authority) was added to the tunnel images. In that case, rebuild those images on the new release and pin the digests of the rebuilt images. The step comes after the release passes verification and before the new release is prepared.